The tool search tool on Claude Platform finds deferred tools, those marked `defer_loading: true`, but the application still runs the tool that was found. Asked "What is the weather in San Francisco?", `claude-opus-5-6` searches the catalog, discovers a deferred `get_weather` tool and calls it. The response then ends with `stop_reason: "tool_use"`. The application runs `get_weather` and returns a `tool_result`, just as it does for normal tool calls.